Claude for Manufacturing is a plugin kept in Anthropic's GitHub repository anthropics/claude-plugins-official. It bundles skills for the work a plant runs on: quoting make-to-order jobs, writing nonconformances and 8Ds, diagnosing breakdowns and reporting the morning numbers. Its README gives its maintenance status as a reference implementation. According to that notice, the plugin is not actively maintained or monitored, it does not accept contributions, and it is provided AS IS, without warranty.